The error bars looked reassuringly narrow. A team building parts-catalog search has Claude generate a retrieval index from a prompt, builds it once for each prompt version, and scores that index over many repeated runs. Every check passes, so they trust each small gain.

Those intervals answer a narrower question than the team assumes. In a hillclimb, the loop of changing a Claude-powered app and rerunning a fixed eval, each version tried is a variant and each repeated run is a rep. When the artifact is built once per variant and every rep reads that same build, the reps and their confidence intervals measure only the noise of scoring a fixed build. The build's own run-to-run variance is sampled just once per variant, so no gate in the loop can see it. Rebuilding the index with an unchanged prompt is what exposes it.